**If I create the CA myself for a Claude Enterprise MCP tunnel, its key never touches the deployment, correct?**

That depends on which of two similar-sounding options you mean. The tunnel stack's proxy, `mcp-proxy`, needs a server certificate from a certificate authority (CA) that the tunnel trusts. With **Your own CA**, you create the CA, but its key still ends up in the deployment. The **Setup token** option also leaves the CA key in the deployment. Only **Your own server certificate** keeps the key outside, and it costs you more work: you create a dedicated CA, you issue the server certificate, and you renew it yourself. If keeping the key out is the goal, hand the deployment a certificate rather than a CA.